**Checking eligibility before writing a Slack audit tool**

Before building a tool that reads how Claude is configured in Slack channels, a developer should confirm two conditions. The organization has to be a Claude Enterprise organization, since no other kind can use the interface. The developer also has to accept working with a beta feature. That feature is the Claude Tag API, and the beta header that goes with it is `experimental-claude-tag-2026-10-21`.